Priya maintains a shared client library for her company's Claude integrations. Her parser throws an error whenever it meets a `type` value it has not seen, and she is about to apply that habit to the report of changes the API makes to a request's input.

That report is `input_transformations`, a response field of the beta Messages API (`POST /v1/messages`) that requires the header `anthropic-beta: thinking-binding-controls-2026-08-01`. It has two entry types today, `thinking_dropped` and `thinking_mismatch_allowed`. Both carry the fields `type`, `path` and `reason`:

```json
{"type": "thinking_dropped", "path": "messages.1.content.0", "reason": "model_binding_mismatch"}
```

More entry types may be added over time, so a strict parser would break when one appears. Priya's library should handle the two known types and ignore any type it does not recognize.